Versions 2.1.287 and 2.1.286 are the two minimums for one Claude Code feature. The first applies to the terminal, where `claude --version` reports what you have. The second applies to the Claude Desktop app, which ships a separate copy of Claude Code; entering `/status` in a local Code tab session shows its version on the **Claude Code** row, for example `2.1.286`. The feature is mods, plugins made of event handlers that run inside Claude Code, and they are turned on by default. Check the version in the place where you use them.